Handing smart reports to a delegate in Claude Enterprise doesn't loosen privacy protections, because the guardrails that apply to other smart reports also cover the ones delegates run. User emails and session IDs are shown in what is called the attributed view. A delegate who doesn't see that view should know it depends on an organization setting being on, named "Allow attribution to individual users".